**Questions and answers: how files leave an EFS bucket**

An Enterprise Frontier Safeguards (EFS) bucket on Claude Platform is an Amazon S3 bucket created by Anthropic's Terraform setup, with seven IAM roles for Anthropic.

*When does a transcript expire?* After `transcripts_expiry_days`, which is 28 by default and allows 1 to 28. Only a number from Anthropic justifies changing it. The leftover noncurrent version expires 3 days afterwards. Review summaries use this period too, unless `review_expiry_days` is shorter.

*And cases, notices and responses?* They follow `review_expiry_days`, counted from the latest write or replacement. The default of 2555 is roughly 7 years, and 1 to 9999 is accepted. An unfinished review does not delay expiry, so allow 8 or more days beyond the time to respond to a case. Reducing the number affects existing files as well.

*Which roles can delete transcripts and review files?* The transcripts role can permanently delete under `transcripts/`, although it cannot read what it wrote. In the review role, only the source identity `anthropic-efs-review-removal` deletes, and your responses are outside its reach.

*Can deletes be audited?* CloudTrail data events on the bucket log each delete by a role, with the role and source identity. Lifecycle expiry is absent from them. Anyone in the account able to create IAM roles, or holding wide S3 and KMS rights, can also read and delete files and cut off Anthropic's access.

*Does removing Anthropic's roles empty the bucket?* No. A `terraform destroy` targeting `aws_iam_role.anthropic` and `aws_iam_role.transcripts_and_review`, run with the original region and values, leaves the bucket, key and lifecycle rules. Expiry continues, and retained data stays until you delete it.

*Can Terraform destroy the bucket itself?* `prevent_destroy` blocks that while the block is in the file. Deleting the block lets the next apply destroy it, unless `terraform state rm` came first.